# Design note: four timers in the Claude Code self-hosted runner

The runner is the process that executes Claude Code cloud sessions on your hosts in a self-hosted environment (public beta, Team and Enterprise plans). Four of its waiting periods have no CLI flag. They are read from the environment only, are given in milliseconds, and are left at their defaults in most deployments.

**Two holds keep a session counted as busy.** After a background task finishes, the follow-up turn that reads its result may not have started yet. `SELF_HOSTED_RUNNER_BG_RESULT_GRACE_MS` (default `30000`, Claude Code v2.1.228 or later) sets how long the runner treats the session as busy in that gap. After a turn finishes, the session's process reports the turn's end to Anthropic. `SELF_HOSTED_RUNNER_POST_TURN_SETTLE_MS` (default `7000`, v2.1.275 or later) caps how long the session counts as busy for the `--drain-wait-sec` drain during that report. Neither hold can be switched off: `0` or an unusable value falls back to the default.

**One grace period follows the lifetime limit.** A session that reaches its `--kill-session-after-min` limit is given time for a running turn to finish or for the release to complete. `SELF_HOSTED_RUNNER_MAX_LIFETIME_GRACE_MS` sets that time, with a default of `900000` (15 minutes), and the runner terminates the session afterward.

**One wait covers a child that can't be killed yet.** When a child process is stuck in uninterruptible I/O, the runner waits for the OS to deliver `SIGKILL` before exiting itself. `SELF_HOSTED_RUNNER_SIGKILL_GRACE_MS` defaults to `30000`, but it has a floor of `--post-session-hook-timeout-sec` plus 15 seconds, with 30 more when `--push-outcome-on-release` is set. At defaults, the effective minimum is therefore 75 seconds.